**Q: I inherited our Claude org from another admin. How can I see who gets a connector through managed auth, and with what permissions?**

Check the connector's Configuration tab: go to Organization settings > Connectors and select the connector. Once Managed authorization is set up (the Enterprise-managed auth feature on Team and Enterprise plans, through which an admin authorizes a connector centrally), that tab shows the current state. Applied roles lists which roles connect through managed authorization, and Scopes shows what is granted. Permissions may also have been narrowed for an individual role on that role's Connectors tab. To add roles, click "Edit" next to Applied roles.